**Test plan: error handling in a Java backend and a PHP admin site that use the Claude API**

*Scope.* Both applications call the Claude API through Anthropic's SDK for their language. Each test simulates one failure, asserts which exception class is caught, and asserts whether the application schedules another attempt.

*Imports.* The Java classes come from the package `com.anthropic.errors`. The PHP classes sit in a dedicated namespace, so a full name reads `Anthropic\Core\Exceptions\RateLimitException`.

| Simulated failure | Java class | PHP class | Retry expected |
|---|---|---|---|
| 400 | `BadRequestException` | `BadRequestException` | No |
| 401 | `UnauthorizedException` | `AuthenticationException` | No |
| 403 | `PermissionDeniedException` | `PermissionDeniedException` | No |
| 404 | `NotFoundException` | `NotFoundException` | No |
| 422 | `UnprocessableEntityException` | `UnprocessableEntityException` | No |
| 429 | `RateLimitException` | `RateLimitException` | Yes, unless caused by a monthly spend cap |
| 500 or higher | `InternalServerException` | `InternalServerException` | Yes |
| Network failure | `AnthropicIoException` | `APIConnectionException` | Yes |

*Rows that need extra care.* Six of the eight rows use the same short name in both languages, so their expected values can be shared between the suites. The 401 row and the network row cannot, and copying either one from Java to PHP produces a test against a name that belongs to the other SDK.

*Pass criteria.* The three retryable categories (429, 500 or higher, and network) must be caught in clauses apart from the non-retryable 4xx errors. An application that routes all eight rows through one broad `catch` fails the plan, because that design discards the distinction between statuses that the SDK classes provide.